**`#compact_before_next_turn` and `compact_*` edits**

`#compact_before_next_turn`, the method that schedules a conversation summary in the Anthropic Ruby SDK's beta tool runner under the `compact-2026-09-04` beta, raises an `ArgumentError` if the runner's `context_management` param has a `compact_*` edit. The conflict is checked in the other order too: adding a `compact_*` edit while a compaction is pending raises the same error.